# Troubleshooting: messages from the Ruby MCP tutorial client

This entry applies to `client.rb`, the Ruby chatbot from the Model Context Protocol (MCP) "Build an MCP client" tutorial. It launches an MCP server from a script path and lets Claude call the server's tools.

**No answer yet to the first query.** Rule out the normal startup delay before looking for a fault. The first response might need up to 30 seconds while the server initializes, Claude works on the query and tools execute. Don't interrupt the process in that period. Subsequent replies typically arrive sooner.

**`Failed to spawn server process`.** Make sure the command that runs the server is available: `ruby`, `python3` or `node`.

**`Server process has exited` or `Failed to write to server process`.** Both messages call for the same two checks. Look again at the server path you passed, then run the server command directly to see whether it starts.

**`Tool execution failed`.** Verify that the environment variables the tool requires are set.

**`Anthropic::Errors::AuthenticationError`.** Open your `.env` file and check that it holds a valid `ANTHROPIC_API_KEY`.

**`[Stopped after 10 tool-use turns]`.** This line reports that the client's turn cap was hit. Claude kept asking for tools, so the client stopped at `MAX_TOOL_TURNS`, its limit on tool-use turns for one query, and returned the text collected so far.